Needing to halt some agent sessions quickly, a site reliability engineer issued the stop command on a server whose disk was full. The output read `THE STOP IS NOT RECORDED`.

In the `openshell-policy/` demo of Anthropic's `claude-quickstarts` repository, the dispatcher refuses sessions covered by an `agentpolicy stop`, and `agentpolicy status` lists the stops. This message means the ledger could not be written, because of a full disk or permissions. The sandboxes were still halted, but the dispatcher would serve those sessions again, so he fixes the disk and runs the same stop again.

Later, `agentpolicy resume` with the same scope lifts the stop, frees the work item that the refusal left `stopping`, and interrupts the session so its next message runs. Checking for stuck work items needs API credentials, so he runs it with `ant auth login` done (under `scripts/ops`, with `OPS_ANT_PROFILE=1`).